**Q: I'm new to this and inherited a job that ingests the entire Compliance API Activity Feed. I hear Security posture events can show up late. What should I add, and is one catch-up pass enough?**

Add two re-reads to the job, both against `GET /v1/compliance/activities`:

- **On every run:** set `created_at.gte` to 4 hours before the run starts and read that whole window again.
- **Once a day:** run the same loop with a 15-day window. This pass also picks up an activity that becomes queryable up to 14 days after its `created_at`, and it recovers what was missed if the regular runs fail or stop for longer than 4 hours.

A full-feed integration needs both, because Security posture activities (`org_security_control_attestation_updated`) can become queryable with a timestamp in the past. The windows overlap, so deduplicating on the activity `id` is required.